The European Commission's November 2025 proposal for SFDR 2.0 is what gets modelled when a Claude user requests a simulated Article classification for a fund, so the result describes a proposed framework and not final rules. Proprietary modelling of that proposal is used together with regulatory disclosure data. Both belong to Clarity AI, whose plugin in the Claude marketplace delivers the simulated classifications.